A travel-itinerary app shows a live timeline of the agent's work. When a traveler cancels the museum search and asks for beaches, the developer needs to know where to close the old card and open a new one.

The session's event stream in Claude Managed Agents (beta) marks that boundary. Suppose the app sends a `user.interrupt` event followed by a `user.message` about beaches. First the agent applies the interrupt. Then `user.interrupt` appears on the stream, and a `session.status_idle` event ends the interrupted turn. After that, the agent starts its next turn with the beach message that was already sent.

So the museum card closes at the idle event, and the app should keep reading the stream for the new turn. One exception applies: a workflow run that is still running can keep the session `running`, and the idle event might not arrive.